Any back-pay amount produced by the wage-hour-qa skill, in Anthropic's claude-for-legal employment-legal plugin, must carry a verify tag on the same line as the number:

`[verify — consult wage-and-hour counsel before asserting or paying]`

The skill's stated reason is that the computation is specialist work and that the skill itself is scaffolding, not opinion. The requirement covers every back-pay figure Claude produces with the skill.